# Running a network diagnostic with the Zoom Probe SDK

The Zoom plugin is a Claude plugin for planning, building and debugging Zoom integrations. It lives under `partner-built/zoom-plugin` in Anthropic's knowledge-work-plugins repository on GitHub. Its probe-sdk skill carries a JavaScript example named the Comprehensive Network Diagnostic Pattern, which demonstrates a network diagnostic with the Zoom Probe SDK, the package `@zoom/probesdk`.

The example opens by importing the `Prober` class and creating one instance of it:

```javascript
import { Prober } from "@zoom/probesdk";

const prober = new Prober();
```

The diagnostic itself is a single awaited call, `prober.startToDiagnose(jsUrl, wasmUrl, config, callback)`. When the call resolves, its value is the final report. While the run is under way, the callback in the fourth position is handed `stats` objects.

The first two arguments are optional. A value for `jsUrl` points to a custom hosted prober.js, and a value for `wasmUrl` points to a custom hosted prober.wasm loader. The example supplies neither and passes an empty string in both positions.

The third argument is a plain object with three keys:

```javascript
const jsUrl = "";   // optional custom hosted prober.js
const wasmUrl = ""; // optional custom hosted prober.wasm loader

const config = {
  probeDuration: 120 * 1000,
  connectTimeout: 20 * 1000,
  domain: "zoom.us",
};
```

In the example, `probeDuration` is written as `120 * 1000`, `connectTimeout` as `20 * 1000`, and `domain` as the string `"zoom.us"`. With these three values prepared, the example awaits `startToDiagnose` and stores the result in a constant named `report`.